Hannah reviews most of the code on her team. A colleague has asked Claude in Slack to fix a date-parsing bug, and she isn't sure where to look for the change. She guesses that it might carry her colleague's name or sit somewhere outside her usual review list.

Claude Tag opens pull requests under its own GitHub identity. Anything it opens on GitHub is authored by the Claude GitHub App. A pull request is a proposed code change opened for review, and the ones from Claude Tag appear in the team's review queue like any other pull request.

Hannah therefore checks her normal queue and looks for the Claude GitHub App as the author. The pull request also links back to the Slack thread it came from, so she can follow the link to read the original report and the progress that Claude posted there.